How far has a later variant of a Claude app moved from the baseline in total? A `/claude-api build-eval` report answers with a cumulative vs-baseline diff, provided that the `v<N>` directory holds the right copies. Two are needed for every file that was edited, one showing it before and one after. These before/after snapshot pairs follow the naming `<name>.before.<ext>` and `<name>.<ext>`, and the `baseline` directory does not need them.